**SCIM provisioning in Claude for Government**

SCIM is the standard protocol that identity providers use to push users and groups to a connected service automatically. In Claude for Government, it keeps accounts created, updated, and deactivated in step with the agency's directory. Connecting it is optional, and without it users are created the first time they sign in. With SCIM on, a person the directory has never sent still gets an account at first sign-in, provided that a sign-in rule (a routing rule evaluated at sign-in) covers them.